At a consulting firm, NDAs are screened by whoever needs them signed: sales staff, project managers and two paralegals. Each applies slightly different rules, so Nadia, the senior counsel, still receives routine agreements that never needed a lawyer.

Nadia has already customized `/review` in Claude Cowork. This skill from the Commercial Legal plugin reviews an NDA against a playbook, and her version now carries the firm's full playbook checklist, its approved jurisdictions and its escalation triggers. The next step is to share that customized skill with her teammates. Once they use it, every requester and paralegal screens NDAs the same way, and counsel sees only the paper that actually needs a lawyer's attention.